**Q: Claude's response stopped at a `compaction` block, and my async job finished right then. Anything to watch for with caching or thinking?**

There are two risks on the Claude Messages API. The first concerns prompt caching. A late result (an async result delivered later in the conversation) sent right after a response that ends at a `compaction` block can invalidate the cache, starting from the call's latest result before the block.

The second concerns preserved thinking, which runs a prefix check on the earlier conversation. After a compaction summary, two items should stay untouched: any call that was still running at that point, and that call's latest result before the summary. Dropping or editing either one can fail the check, and the outcome of a failure depends on the model.